**I copied a teammate's logging code, and every `anthropic-priority-*` header comes back empty for me. What are they?**

Those Claude API response headers are for Priority Tier only, so don't expect them outside it. There are six. For input they are `anthropic-priority-input-tokens-limit`, `anthropic-priority-input-tokens-remaining` and `anthropic-priority-input-tokens-reset`. For output they are `anthropic-priority-output-tokens-limit`, `anthropic-priority-output-tokens-remaining` and `anthropic-priority-output-tokens-reset`. Each `-limit` header gives the maximum Priority Tier tokens of that kind allowed within any rate limit period. Each `-remaining` header gives the Priority Tier tokens left before rate limiting, rounded to the nearest thousand. Each `-reset` header gives the time, in RFC 3339 format, when that Priority Tier limit is fully replenished.